Write the prompt, reply to Claude's clarifying questions, steer while the job is in progress, and review what comes back. A person who does these four things has taken a multi-step task from start to finish with Claude handling the planning and execution. This is how end-to-end delegation works in Claude Cowork, where Claude operates directly on files, folders, and apps.